**Our developers have started using Claude Code, and our company already has zero data retention with Anthropic. Is Claude Code included, or does it depend on how they use it?**

It depends on how they access it. An Anthropic zero data retention (ZDR) agreement covers Claude Code in two cases. The first is Claude Code accessed via the API with your Commercial organization API key. The second is Claude Code for Enterprise plans. Claude Code used from a consumer account on Claude Free, Pro or Max isn't among the products to which ZDR applies. Keep in mind that Anthropic reviews and applies ZDR requests per organization, which matters if your company has more than one organization.